# Deleting a chat file with the Compliance API

The Claude API's Compliance API includes an endpoint named Delete file, which removes one specific file. It uses the HTTP `DELETE` method on this path:

```
DELETE /v1/compliance/apps/chats/files/{claude_file_id}
```

Deletion through this endpoint is permanent. The operation is destructive, and once it has run it cannot be undone, so the identity of the target file has to be right before the request goes out.

## Naming the file

The endpoint has a single path parameter, `claude_file_id`. It is a string holding the file's tagged ID. An example of such an ID is `claude_file_abc123`, and placing it in the path produces `/v1/compliance/apps/chats/files/claude_file_abc123`.

## Request headers

Two headers are listed for the endpoint. The first, `anthropic-version`, is a string and is not marked optional. The second, `x-api-key`, is also a string but is optional.

## What a success looks like

When the deletion succeeds, the Compliance API answers with HTTP status 200 and a small JSON object. Here is a representative body, in which the removed file was `claude_file_xyz789`:

```json
{
  "claude_file_id": "claude_file_xyz789",
  "id": "claude_file_xyz789",
  "type": "claude_file_deleted"
}
```

The body has three string fields: two of them repeat the removed file's ID, and the third states that a deletion took place.